Sven's ski-rental chat relay validates each incoming event against a strict schema, and it keeps rejecting the ones near the end of Claude's streamed reply as "missing fields". He assumed that closing events would repeat the text or the message details.

They carry very little. The Claude API's raw HTTP stream uses Server-Sent Events (SSE), and its two closing markers look like this:

```
event: content_block_stop
data: {"type":"content_block_stop","index":0}

event: message_stop
data: {"type":"message_stop"}
```

`content_block_stop` ends one content block and identifies it by `index`, the same number seen on that block's start and delta events. `message_stop` ends the whole message and holds only its `type`. Between the two comes `message_delta`, which is where `stop_reason` and usage are reported. Sven's schema should expect `type` and `index` for the block marker, and `type` alone for the message marker.